A single credential would be simpler, argues the developer of a sports league's season-end tool, which exports staff projects from Claude Enterprise and then removes the originals. One key, all permissions, shared by both stages.

Claude's Compliance API calls for a different design. A Compliance Access Key should carry the smallest set of scopes (permissions) that the integration needs, and a workflow that both reads and deletes should use two keys with separate scopes:

- The export stage gets a key with `read:compliance_user_data`, which reads chats, files and projects.
- The removal stage gets a key with `delete:compliance_user_data`, which permanently deletes chats, files, projects and code artifacts.

With this split, a leaked read key cannot delete data. Scopes that neither stage uses, such as `read:compliance_activities` for the Activity Feed, stay off both keys. The primary owner or an organization owner creates each key in claude.ai.